A hobbyist writing a chess-opening tutor on her laptop has a new Claude Console account and two ways to prove who she is: create a key or sign in from the terminal. Nothing is deployed yet, and she is the only one running the code.

For local development against the Claude API, signing in with the `ant` CLI is the recommended choice. Once the CLI is installed, one command starts it:

```bash
ant auth login
```

A browser window opens. On the first sign-in she is asked to pick a workspace. Anyone who belongs to more than one organization selects the organization first; with a single organization, that question doesn't come up. From then on, the Anthropic SDK and the CLI use her credentials automatically, unless `ANTHROPIC_API_KEY` is set. The recommendation covers local work. Code running in CI or on a server with an identity provider should use Workload Identity Federation instead.